# Four anti-patterns in enrollment link handling on Claude Platform

On Claude Platform, an enrollment link sends an end customer to Anthropic's Verification Portal, where they attach their user profile (the record that identifies their traffic on your platform) to their own Anthropic organization. Each habit below conflicts with how the link behaves.

**Generating links early and storing them.** A link stops working at the time in its `expires_at` field, about an hour after creation. One prepared in advance and dropped into an email may be dead before anyone reads it. Request the link at the moment the customer asks, for instance when they press a button in your product. Within its lifetime the same link can be opened repeatedly.

**Issuing a new link to revoke an old one.** Every creation call returns a fresh link and leaves earlier ones untouched, so they stay usable until their own expiry. A new call is the remedy for an expired link. If the link lapses before an admin or owner opens it and logs in, the portal shows **This invitation has expired** and tells the customer to ask you for another.

**Extracting the token or assembling the URL.** A `user_profile_action_url` response carries a `url` resembling `https://portal.anthropic.com/enroll?enrollment_token=...`, but that format can change. Hand the string over exactly as received. Don't parse it, and don't construct one.

**Posting the link where many people can see it.** Whoever holds the link can use it until it expires, so it belongs only with the end customer it was created for. Address it to an admin or owner of that customer's Anthropic organization, since no other role can link a user profile.